A freelance event planner named Jamal wants to try an AI phone caller on a few venue inquiries, but he first wants to know how setup works and how the calls are paid for.

For PlaceCall, a Claude marketplace plugin that makes calls to US businesses, connecting means signing in with Google or email. A PlaceCall account is then created automatically and comes with free credits, so Jamal has no separate registration to complete. Two things draw on that account: calls and place suggestions, the latter being recommended businesses that each come with a phone number and a ready-to-use brief. Both use prepaid credits from the PlaceCall account. Jamal can therefore sign in and start his venue inquiries on the free credits the account arrives with.